`ant.sh` is the installer for the Anthropic CLI (`ant`) on Linux, WSL and macOS. It fetches the latest release and needs no sudo:

```sh
curl -fsSL https://platform.claude.com/install/ant.sh | sh
```

The same line doubles as the upgrade path when it is run a second time. Replacing the trailing `sh` with `sh -s X.Y.Z` pins the install to a specific version.